"Anthropic Education Report: How people check Claude's work" reports that errors caught too late spur new discernment habits. Discernment, one of the four Ds in the AI Fluency framework, was the report's subject: 129 Claude Academy participants were asked what it looks like when they work with Claude. The report sits in Claude Academy's "Collaborating with AI" collection.